A London solicitor holds emails that an opponent disclosed in one claim. They would be useful in a timeline for a different claim, and she wonders whether she can simply add them.

The chronology skill in the litigation-legal plugin, published in Anthropic's anthropics/claude-for-legal repository, addresses this case. According to the skill, in England and Wales (CPR 31.22) documents obtained through disclosure are subject to the implied undertaking: they may be used only for the purpose of the proceedings in which they were disclosed. It lists three exceptions: the court grants permission, the disclosing party consents, or the document has been read in open court.

The skill states that using such documents for a different matter, a different claim or a commercial purpose without permission is a contempt. It therefore has Claude ask about disclosure first and flag the restriction if the solicitor cannot confirm her use is permitted.